**How to set the model and effort level for Claude Duet**

These steps follow Anthropic's Claude changelog announcement of December 21, 2026, which said that users can now choose a model and an effort level for Claude Duet.

1. **Check your plan.** The option is available on Pro, Max, and Ultra plans. If you are on a Team plan, there is one more condition: your organization's settings have to allow it.
2. **Open Settings.** This is where you make both selections for Claude Duet.
3. **Pick a model.** Choose from the models that appear for you. Which ones you see depends on two things, your plan and your organization's settings.
4. **Pick an effort level.** Effort is the second selection, made in Settings alongside the model.
5. **Chat or start a task.** What you selected applies to chat and to the tasks that you start.

**If you are on a Team plan and cannot make a choice:** availability on Team plans is conditional on the organization's settings, so those settings are the thing to check.

**If your model list differs from someone else's:** compare plans and organization settings, because the changelog names those as the factors that determine which models a Claude Duet user sees.